**Where the memory tool keeps its data**

*A teammate says Claude's memory tool is a database that Anthropic hosts for us. I'm building a language tutor that should track each learner's progress from one chat to another. Is he right?*

He has the purpose right and the hosting wrong. The memory tool in the Claude API lets Claude store information and retrieve it across conversations, which suits a tutor that follows a learner's progress. The information lives in files that you control.

Memory is an Anthropic-schema client tool. Anthropic publishes its schema and trains Claude on it, but when Claude calls the tool, your application runs the call and sends back the `tool_result`.